Gateway aliases and other model names that Claude Desktop can't match to a Claude model got Medium as their default effort in v20.24353.0 on 2027-01-05, which was often a drop from the earlier level. This affected third-party (3P) deployments. To give users a choice of level, an administrator adds `behavesAs` to the model's entry in `inferenceModels`. To have the default model begin at a level other than Medium, the administrator sets `defaultModelEffort`.